**Q: We've been planning around Claude Managed Agents, and a teammate says we can simply add the desktop-control toolset there like any other tool. Is that right?**

Your teammate is mistaken for now. The computer use tool, which gives Claude screenshots plus mouse and keyboard control through `computer_toolset_20260801`, isn't currently available in Claude Managed Agents. To use it, add `{"type": "computer_toolset_20260801"}` to the `tools` array of a Messages API request with a model that supports the toolset, such as `claude-opus-5-6`. Your own application then runs each action Claude requests in an environment you control, returns the results and calls the API again. If desktop control is a requirement for your project, plan for that application-side loop instead of counting on Claude Managed Agents.